**My Claude app on iPhone is supposed to be getting a new design. Am I going to lose my old conversations or have to set my projects up again?**

No. Anthropic is gradually rolling out a refreshed look for Claude's mobile apps, and Claude for iOS is where the rollout starts. Your chats, your projects, and your plan all stay the same through the change. Because the rollout is gradual, the new look may reach your phone at a different time than it reaches someone else's. When it arrives, the conversations and projects you had in Claude for iOS before the refresh are still there.